When a meeting is created through the Zoom REST API, its details travel in a JSON body. One example nests `join_before_host` and `waiting_room` inside a `settings` object and keeps `topic`, `type`, `start_time` and `duration` at the top level, writing the start time as `2025-03-15T10:00:00Z`.

```json
{
  "topic": "Team Standup",
  "type": 2,
  "start_time": "2025-03-15T10:00:00Z",
  "duration": 30,
  "settings": {
    "join_before_host": false,
    "waiting_room": true
  }
}
```

This body appears in the Quick Start of `build-zoom-rest-api-app`, a skill in the partner-built Zoom plugin for Claude.